The team behind a warehouse MCP server has to restructure its stock-alert payload: a field that was a string must become an object. Partners' agents subscribed months ago, and the lead developer's plan is to swap the format overnight and email everyone.

SEP-3415 (created 2026-10-05), which defines the MCP Events extension for protocol revision `2026-07-28` and later, sets out a different route. Retyping a field in an event type's `payloadSchema` or `inputSchema` is not an additive change, and a breaking change SHOULD be published under a new event name.

The server lists the new event type in `events/list` and serves it alongside the old one for a migration period, so that partners can subscribe to the new name while their existing subscriptions continue. After that period, the old name is removed.